Rosa runs operations for a small online ticketing company, and a colleague has asked her to look for a device-related add-on for Claude. Before she passes anything along, she wants to know whether anyone has confirmed who built it.

In the Claude plugin marketplace on claude.com she finds a plugin called Fingerprint, described as "Fingerprint Device Intelligence". Its listing, at claude.com/marketplace/plugins/fingerprint, shows a developer tier, and for Fingerprint that tier is Verified. The listing explains the label: "Verified plugins come from developers whose identity Anthropic has verified."

That answers Rosa's question. The Fingerprint plugin comes from a developer whose identity Anthropic has checked, and the Verified label, as the listing defines it, concerns that identity. The same page has an "Add to Claude" link, which opens in a new tab.